Before letting a Claude Code helper near the inventory database, a database administrator named Fatima asks exactly which statements its guard stops, and whether typing `drop` in lowercase slips past.

The guard is `validate-readonly-query.sh`, the `PreToolUse` hook script that checks each Bash command from the `db-reader` subagent before it runs. With the command held in `$COMMAND`, the check is:

```bash
if echo "$COMMAND" | grep -iE '\b(INSERT|UPDATE|DELETE|DROP|CREATE|ALTER|TRUNCATE|REPLACE|MERGE)\b' > /dev/null; then
  echo "Blocked: Write operations not allowed. Use SELECT queries only." >&2
  exit 2
fi
exit 0
```

The match is case-insensitive and whole-word, so lowercase `drop` is caught. Nine keywords trigger a block: INSERT, UPDATE, DELETE, DROP, CREATE, ALTER, TRUNCATE, REPLACE and MERGE. Exit code 2 stops the command. A write that uses none of those words is let through, so Fatima still needs to give `db-reader` a read-only database user.